Pilots who fly a company's survey drones will soon have a support agent, and it needs more than one ability, including a lookup over the product manuals. The developer starts hand-writing a bracketed list for the terminal and loses track of the commas.

The `ant` CLI builds arrays from repeatable flags. On `ant beta:agents create`, part of the beta agents resource, each `--tool` appends one element, so two tools take two flags:

```bash
ant beta:agents create \
  --name "Drone Support" \
  --model '{id: claude-opus-5-6}' \
  --tool '{type: agent_toolset_20260401}' \
  --tool '{type: custom, name: search_docs, description: Search the documentation, input_schema: {type: object, properties: {query: {type: string}}}}'
```

The second element is a custom tool named `search_docs`, whose `input_schema` describes an object with a string property, `query`. Both values use relaxed YAML-like syntax with unquoted keys. The `--event` flag repeats in the same way, adding one element per use.